# Troubleshooting: git clone problems when installing Claude Code plugins

**Symptom: `SSH not configured, cloning via HTTPS`**

Claude Code prints this notice while a plugin command runs. When the command succeeds, the notice needs no action. When the command fails on a private repository, set up a git credential helper that stores a token for `https://github.com`.

**Symptom: an SSH error during a later install or update**

An SSH error can show up afterwards, when you install or update a plugin, for instance from the `/plugin` panel inside a session. Set `CLAUDE_CODE_PLUGIN_PREFER_HTTPS=1` in the shell you launch Claude Code from:

```shell
export CLAUDE_CODE_PLUGIN_PREFER_HTTPS=1
claude
```

**Symptom: `Couldn't install: <plugin> (<reason>)` or `Failed to install: <plugin> (<reason>)`**

You picked plugins in the `/plugin` menu, not one of them installed, and the menu closed with this summary. The text in parentheses names what went wrong, and that is the thing to fix.

**Symptom: the reason stops after one line**

Certain reasons are cut to their first line in the summary, and git's output after a failed clone is one of them. A shortened summary ends with this sentence:

```text
Installing a plugin from its details (Enter) in /plugin shows its full error.
```

To read the rest:

1. Run `/plugin` in a Claude Code session.
2. Select the plugin on the **Discover** tab.
3. Press **Enter** and install it from its details.

If the install fails again there, the details view displays the entire error rather than its opening line.